A platform engineer supports two teams using Claude in Slack, one on Anthropic's hosting and one behind the company's own proxy. Both ask what happens when Claude calls a host nobody has configured.

Claude Tag treats the two setups slightly differently. In an Anthropic-hosted environment, three settings can allow a host: a domain entry (a hostname added to a bundle), a connector (a credential with allowed websites), or the network access setting of the channel's environment. A host that none of the three allows stays unreachable.

A self-hosted Agent Proxy, the component that forwards the sandbox's requests, refuses a request to any host that no domain entry or connector allows. There are a few exceptions, such as the Anthropic hosts allowed by default. For the self-hosted team, the engineer should plan on a domain entry or connector for each host they need.